A policy analyst reads that Anthropic has released a new model and asks her IT lead when she can try it. The IT lead supports both the agency's government desktop app and a separate project on Amazon's government cloud, so he has to give two answers.

For Claude for Government, Anthropic says the application typically receives new Claude models shortly after their commercial release. Arrival alone doesn't give her access, because administrators choose which models each user can access; Anthropic's page "Model availability in Claude for Government" has the current list. For Claude in Amazon Bedrock in AWS GovCloud, the process differs: AWS authorizes each model separately, and the current list appears under "AWS services in scope for FedRAMP." He checks the first list for her desktop app and the second for the Bedrock project.